Users, organizations and groups in Bitly each have matching tools available from Claude. The user tool is `get_user`, and the organization tool is `get_organizations`. Groups have four in this set: `get_groups`, `get_group_details`, `get_group_short_links` and `get_group_short_links_sorted`. These six tool names appear in the Claude marketplace listing for the Bitly plugin, which manages Bitly links and QR Codes from Claude.